**Subject-matter eligibility in the invention-intake skill**

The ip-legal plugin in Anthropic's claude-for-legal repository includes `/ip-legal:invention-intake`, a skill that has Claude give an invention disclosure a first-pass screen. The screen is not a patentability opinion. Its third check, Screen 3, concerns subject-matter eligibility under § 101 and asks one question: is the invention an abstract idea, a law of nature or a natural phenomenon? The skill describes this as the hardest of its screens, the most litigated, and the one most likely to require a specialist's read.

Each screen ends in a verdict of ✓ (clear), 🟡 (flagged) or 🔴 (red flag). Several patterns draw a 🔴 under § 101. One is a pure business method that has no technical implementation, such as "a method of pricing widgets more efficiently." Another is a mathematical algorithm standing alone, and writing it out as pseudocode does not change that. Organizing human activity, meaning scheduling, pairing, matching or reviewing, is flagged when no technical improvement comes with it. So is a claim that reads as "do [known thing] on a computer" and leaves the computer itself no better.

For software and AI inventions, the skill lists three green flags. The first is a technical improvement to the computer itself, which may be a new architecture, training technique, hardware/software interface or security mechanism. The second is specific technical means, not just results. The third is an improvement to a technical field, with image processing, compression, cryptography and robotics as examples, provided that the technical means are described.

Cases that fall between these lists are not decided by the screen. Anything borderline receives a 🟡 and the note "§ 101 — route to specialist for Alice/Mayo analysis." The skill's stated reason is that a non-specialist should not call a close § 101 question.